**Switching on a plugin for a whole team**

A platform administrator has updated her analysts' devices to Claude Desktop 7.37095.0. Claude still can't read a reporting plugin's files in local Code sessions and reports `Path is outside the workspace folders allowed by your administrator`.

Because the devices' Claude Code managed settings set `disableSideloadFlags` to `true`, the next step is to turn the plugin on for the device. She opens the managed-settings file, profile, or `HKLM` registry policy that sets `disableSideloadFlags`. Under `enabledPlugins`, she adds the plugin as `plugin-name@marketplace-name`, set to `true`. The marketplace's name is the `name` in its `marketplace.json` file.

Claude Code then installs the plugin and keeps it on for everyone who receives those settings. She should review the plugin first, because its hooks then run for those users even where `allowManagedHooksOnly`, which stops users' own hooks, is `true`.